**Q: I'm going through the BambooHR tools that Claude gets. What are the exact names of the ones for employees and for querying data?**

For employees and datasets, the BambooHR listing in the Claude marketplace includes these tools:

```
get-employee
get-employee-table-data
get-employees-directory
get-data-from-dataset-v2
get-fields-from-dataset-v1-2
get-field-options-v1-2
```

The first three names refer to employees, and the other three refer to datasets, fields and field options. Version suffixes differ among them: `get-data-from-dataset-v2` ends in `v2`, while the two field tools end in `v1-2` with a hyphen. The listing's description says that Claude can look up employee records, pull job history and build ad hoc queries against employee data.